Before launching a recipe-categorizing feature for grocery chains, an engineering lead asks a planning question. All the chains send traffic under one common identity, so if that identity gets limited or blocked, who is hit?

Every chain under it is. The feature is a non-promptable offering on Claude Platform, served with Enterprise Frontier Safeguards (EFS). In that setup, one user profile marked as non-promptable can cover many end customers, meaning the company's own customers. This is a shared user profile, and a restriction or ban on it affects every end customer it covers.

The lead should count all chains on the shared profile as affected together when planning for that case. End customers who store their own safety data and review their own Safety Cases aren't covered by the shared profile, because each of them needs a separate user profile.